A help-desk lead named Jonas notices that his agent still carries full reply drafts and article text from tickets closed long ago. He needs only a brief note on each closed case.

SDK-based context compaction produces notes of that kind. Enabled through `compaction_control` on `client.beta.messages.tool_runner` in the Anthropic Python SDK (0.74.1 or later), it clears the history at a token threshold and resumes from a summary. In the Claude Cookbook run published November 24, 2025, each finished ticket shrank to its issue, category, priority, team, status and a one-line description of the response:

```
**TICKET-1 (Chris Davis) - COMPLETED**
- Issue: Account locked, unlock email link not working
- Category: account
- Priority: high
- Team: account-services
- Status: resolved
- Response: Provided guidance on checking spam folder, link expiration (1 hour), and requesting new unlock link
```

Full tool results and drafted text were not kept. For Opus 4.6, server-side compaction is recommended.